**Processing a PDF under HIPAA readiness**

An organization with HIPAA readiness enabled has two ways to give Claude a PDF, and just one is eligible. Uploading the document to the Files API takes it outside HIPAA eligibility. Including the document inline in a `/v1/messages` request keeps it eligible. The inline route is what PDF support in the Messages API covers, a feature that also qualifies for zero data retention under Legacy ZDR and Enterprise Frontier Safeguards ZDR (beta).